By default, a matching rule in Anthropic's hookify plugin displays its message and lets the operation go ahead. To prevent the operation (PreToolUse) or stop the session (Stop events), the rule's author has to ask for blocking explicitly with the value `block`. The permissive behavior is named `warn`, and it applies whenever nothing is specified. Both values belong to the optional `action` field of a hookify rule's YAML frontmatter.

```yaml
action: block
```